React Spectrum (S2) is a plugin with a listing in the Claude marketplace on claude.com. Its stated purpose is building apps with React Spectrum, which is Adobe's component library. The listing appears under the marketplace's plugins path, at https://claude.com/marketplace/plugins/react-spectrum-s2, and it carries an "Add to Claude" link that opens in a new tab.